# A Zoom Cobrowse session from start to finish

The zoom-cobrowse-sdk skill belongs to the partner-built Zoom plugin in the anthropics/knowledge-work-plugins GitHub repository. It describes the most common production flow for the Zoom Cobrowse SDK, a JavaScript library that lets a support agent see a customer's browser activity live. The customer always comes first and the agent second.

**Stage 1: the customer asks for a token.** In this role (`role_type=1`), the backend creates or records the session and hands back a customer JWT, the signed token that authenticates a participant. The skill's token endpoint accepts a POST with a JSON body and answers with a `token` field:

```javascript
// POST https://YOUR_TOKEN_SERVICE_BASE_URL
{
  "role": 1,           // 1 = customer, 2 = agent
  "userId": "user123",
  "userName": "John Doe"
}

// Response
{
  "token": "eyJhbGciOiJIUzI1NiIs..."
}
```

**Stage 2: the SDK starts and a PIN arrives.** The customer SDK starts and receives a PIN. A page learns it by subscribing with `session.on(...)` to the `pincode_updated` event. The value in `payload.pincode` is what the customer shares and what the agent should use.

**Stage 3: the agent enters the PIN.** The agent (`role_type=2`) types in the customer's PIN. The backend checks both the PIN and the state of the session, then returns an agent JWT.

**Stage 4: the agent opens the desk.** With that token, the agent opens the Zoom-hosted desk iframe, or a custom npm agent UI in BYOP (Bring Your Own PIN) mode.

**Throughout: the customer page follows events.** Besides `pincode_updated`, the customer session emits `session_started`, `agent_joined`, `agent_left` and `session_ended`, each subscribed to through the same `session.on(...)` call.